`anthropic_beta_claude_tag_slack_channel` comes with deletion protection, and as a result Terraform needs two applies to remove a Slack channel from Claude Tag. Apply one switches the protection off with `deletion_protection = false` and usually switches Claude off with `enabled = false`; under a restricted compliance configuration, `enabled` is left unchanged. Apply two follows deletion of the resource block and destroys the resource. The removal permanently deletes the channel's settings, sessions, memory and other Claude Tag data. Anthropic's provider works through the Claude Tag API, a beta restricted to Claude Enterprise organizations.